**Worked example: from one checkout spec to a daily refresh in Claude Cowork**

Priya designs a checkout flow and has added the Design plugin to Claude Cowork. The plugin includes `/research-synthesis`, which organizes user research into themes, insights and recommendations, and `/design-handoff`, which produces developer handoff specs from a design. Its skills come shaped to the section order most design reviews expect. Her job is a spec, so `/design-handoff` is the one she builds on.

Her first draft is sound, but it doesn't read like her team's documents. She copies an older spec she admires into Design / Checkout-Redesign, the working folder Claude reads from, so that Claude follows its structure and voice. She also appends "flag anything you're not confident about" to her prompt, which tells her where to start checking.

Once the draft meets her standards, she keeps those practices. A plugin skill is meant to be adapted, and a task's work can be saved as a skill of her own, so she writes:

```
Make what we've done in this task so far into a skill, or edit the /design-handoff skill with my feedback.
```

The channel keeps moving overnight, so she automates the update. She could open Scheduled in the sidebar, but she asks Claude instead:

```
Set up a scheduled task for weekdays at 8am: re-read #checkout-redesign and Design/Checkout-Redesign and re-run /design-handoff, updating the spec file and listing any decisions that changed overnight.
```

The active task, "Spec freshness pass", now runs every weekday at 8 am with her customized skill.